A technical writer had Claude Code reorganizing a set of guides in the background. When she checked the list of jobs, hers was marked failed, and she began retyping her instructions for a new one.

Starting over is unnecessary when the row in agent view reads:

```text
terminal host process died — press Enter to restart
```

The host process is what runs a background session's terminal, and its death doesn't remove the saved conversation. She goes to the failed row in agent view and presses `Enter`. Claude Code restarts the session on a fresh host process, and the conversation resumes.

This recovery doesn't work for a row that runs a shell command. Such a row can't be restarted this way, and the command has to be dispatched again.